**`cost_down_proposals` in the claude-for-manufacturing geometry estimate**

`cost_down_proposals` is an optional list in the geometry estimate contract of the claude-for-manufacturing plugin, where each object has `idea`, `why` and `what_it_would_change`. It is internal only: it never appears on the customer quote and is never offered to the customer. According to the contract, proposing a design change back to the customer is a different workflow with its own gate, and that workflow is not built.